**Q: I only care about one thread inside my Managed Agents session. Can I read just that thread's events, and is there a matching method to send events to it?**

Reading is covered, but there is no thread-level `send` method. In the Anthropic TypeScript SDK, the beta namespace `client.beta.sessions.threads.events` has two methods, and both take `threadID` first:

```ts
client.beta.sessions.threads.events.list(threadID, { ...params })
client.beta.sessions.threads.events.stream(threadID, { ...params })
```

`list` calls GET `/v1/sessions/{session_id}/threads/{thread_id}/events` and returns `BetaManagedAgentsSessionEventsPageCursor`, the same page type that the session-level event list returns. `stream` returns `BetaManagedAgentsStreamSessionThreadEvents`. The `send` method belongs to session events, as `client.beta.sessions.events.send(sessionID, { ...params })`.